The `note` field in the carousel pattern of the `build-mcp-app` skill (mcp-server-dev plugin, anthropics/claude-plugins-official) holds Claude's reasoning for each item in a multi-item MCP app widget. The widget renders it as a small callout on the item's card, so users read the "why" inline. The carousel template styles the callout with small grey text and an orange left border:

```css
.note { font-size: 12px; color: #666; border-left: 3px solid orange; padding: 2px 8px; margin: 8px 0; }
```